Everything a fitness coach bot says runs together in one unbroken line of terminal output, even when the reply has several distinct pieces. Dara, who builds it in Python on Claude Opus 5.6, wants a label before each piece and a line break after it.

Those pieces are content blocks, and a Claude API stream describes each one with three events. `content_block_start` fires when a text or `tool_use` block begins. `content_block_delta` delivers incremental content for each token or chunk. `content_block_stop` fires when the block finishes.

```python
with client.messages.stream(
    model="claude-opus-5-6",
    max_tokens=64000,
    messages=[{"role": "user", "content": "Plan my leg day"}]
) as stream:
    for event in stream:
        if event.type == "content_block_start":
            print(f"[{event.content_block.type}]")
        elif event.type == "content_block_delta":
            if event.delta.type == "text_delta":
                print(event.delta.text, end="", flush=True)
        elif event.type == "content_block_stop":
            print()
```